**A dashboard that outlasts the session**

Suppose a team asks Claude in Slack for a dashboard and wants to keep opening it after the work is done. Claude can publish it as a web page on claude.ai and link to it from the thread. The end of the session does not take the page down. Its audience is everybody with access to the Slack channel, not only the requester, and the way to get it revised is to ask Claude in the thread. Claude Tag calls this result a hosted page.